**Allowing or blocking keep-awake for an organization**

An organization can decide whether users of Claude Desktop on third-party (3P) may have the app stop their devices from sleeping when idle. Blocking the feature also removes its toggles from view. The choice affects scheduled tasks that run on the device, because a task that misses its time while the device sleeps runs once after the device wakes. The key that allows or blocks keep-awake is `keepAwakeEnabled`.